**Showing terminal users a Claude Code mod button's hotkey**

A terminal user looking at `[ Add one ]` can't tell which key presses it, because the default bracketed `Button` in a Claude Code mod displays no hotkey. There are two fixes. One is to write the key into the label text. The other is to add `plain: true`, which produces a form like `1: One`. Both in JavaScript, where `addOne` and `showOne` are the mod's callbacks:

```javascript
Button({ label: 'Add one (a)', hotkey: 'a', onPress: addOne })
Button({ label: 'One', hotkey: '1', plain: true, onPress: showOne })
```